**`/reload-plugins --force` after installing skill-creator**

`/reload-plugins --force` makes the skill-creator plugin's skills available in the current Claude Code session when the ordinary reload stops at a warning. If the install summary reports `Run /reload-plugins to apply.`, Claude Code runs that reload for you. The forced form is for the case where the reload warns that your next message would re-read the conversation.

```text
/reload-plugins --force
```